**Worked example: an agent trips the openshell-policy breaker**

Suppose an agent runs under the openshell-policy reference from anthropics/claude-quickstarts, which confines Claude Managed Agents sessions in NVIDIA OpenShell sandboxes. Proposals are off and the reviewer, the service that answers requests for new network rules, is running. The agent is blocked from a host and keeps asking for it.

With proposals off, every proposal counts as a rejection. The `breaker` setting in `agentpolicy.yaml` stops a session after `max_rejections` rejected proposals, 3 by default and counted since the session was last resumed, so the third request stops it. A single decision would have been enough had its code been in `stop_on`, which by default holds `suspicious`, the Claude reviewer's code.

Nobody is alerted. A tripped breaker is only a line in a file or terminal, as are a proposal left for a person and a dead audit collector. An operator who follows the README watches the ledger for `"kind": "stop"`, `"action": "escalate"` and `"kind": "audit_gap"`, and runs the services under a supervisor that restarts them.

While the stop stands, the session is refused whenever the Managed Agents API hands it out, and its work item stays `stopping`, which nothing releases on its own. Promote also omits the session's grants from its `policy.yaml` diff. The operator lifts the stop:

```sh
agentpolicy resume --session sesn_...
```

`resume` lifts only a stop with the same scope. It force-stops the stuck work items and sends `user.interrupt`, closing the refused tool call so the next message runs. These calls, like those of `stop` and the reviewer, use the operator's credentials (`ant auth login` or `ANTHROPIC_API_KEY`); without them the command does the rest and reports what it could not do.

The session then gets a new sandbox built from the profile's current starting policy. Its granted rules and its `/workspace` contents are gone.